**Added a group chat to the iMessage plugin, and the assistant never answers in it. What am I missing?**

Check `mentionPatterns`. In the `access.json` of the iMessage plugin for Claude Code, this key is an array of case-insensitive regexes that count as a mention of the assistant:

```jsonc
"mentionPatterns": ["^claude\\b", "@assistant"],
```

It is required for any group that uses `requireMention`, the group setting that limits replies to mentions and defaults to `true`. Since iMessage has no structured mentions, a group with no pattern set never produces a match. Matching ignores case, so `^claude\\b` catches a message starting with "Claude" or "claude". You can set the list with a command:

```
/imessage:access set mentionPatterns '["^claude\\b", "@assistant"]'
```